# Comparing the Revenue and Sales Cutoffs in Business-Pulse

The business-pulse skill in Anthropic's Small Business plugin produces a pulse, a status report that rates parts of a business green, yellow or red. Two of its default ratings track a trend, one over a month and one over a week, and they differ in how much decline they tolerate.

| Measure | Compared with | Green | Yellow | Red |
|---|---|---|---|---|
| Revenue trend (month over month) | the previous month | ≥ 0% | -5% to 0% | < -5% |
| 7-day sales trend | the prior 7 days | ≥ 0% | -10% to 0% | < -10% |

Both measures turn green at 0% or above, so flat results count as green. The yellow band is wider for the weekly figure. A 7% drop in 7-day sales stays yellow, while a 7% drop in monthly revenue is red. The monthly trend sits in the Cash & Finance section of the skill's `thresholds.md` file, and the weekly trend sits in Revenue & Sales.

Failed transactions, also under Revenue & Sales, are judged by amount and count instead of percentage. Any failed transaction over 200 is yellow. Red applies to any failed transaction over 1,000, or to 3 or more failures in the week.

Those amounts carry no currency symbol because amount thresholds are read in the business's own currency. A threshold of "200" means 200 of whatever the business invoices in, so a business invoicing in euros reads it as 200 euros. The file describes such amounts as "attention lines, not legal ones," and says they do not need converting.